**Q: Could someone show a start-to-finish Java snippet? I have two tools defined for Claude and want the text of the last reply on the console.**

Build the beta tool runner from `MessageCreateParams`, loop until it is exhausted, then print the text blocks. Here `getWeather` and `calculateSum` are your `BetaRunnableTool` objects, and the model is Claude Opus 5.6:

```java
AnthropicClient client = AnthropicOkHttpClient.fromEnv();

BetaToolRunner runner = client.beta()
    .messages()
    .toolRunner(MessageCreateParams.builder()
        .model(Model.CLAUDE_OPUS_5_6)
        .maxTokens(1024)
        .addUserMessage("Is it sunny in Lisbon? And what's 8 + 34?")
        .addTool(getWeather)
        .addTool(calculateSum)
        .build());

BetaMessage finalMessage = null;
for (BetaMessage message : runner) {
    finalMessage = message;
}
for (BetaContentBlock block : finalMessage.content()) {
    block.text().ifPresent(textBlock -> IO.println(textBlock.text()));
}
```

The first loop is needed because the Java SDK has no `until_done()` shortcut. The runner executes the tools as that loop advances. In the second loop, `ifPresent` prints a block only when it is text.